# Case walkthrough: a pull request that received no review

Priya opens a GitHub pull request in a repository she believes is covered by Code Review for Claude Code, but the **Claude Code Review** check run never shows up. Her company is on an Enterprise plan. Code Review supports Team and Enterprise plans, provided zero data retention is not enabled.

She and an owner go through the four standard checks. They confirm that the repository is listed and enabled in admin settings, and it is. They confirm that the PR isn't a draft, since Code Review doesn't run on draft PRs, and hers is not one. They verify that the Claude GitHub App still has access to the repository, which is visible in the GitHub organization's settings under **Installed GitHub Apps**, where the app is granted either all repositories or only selected ones. That access is intact.

The remaining check, the review trigger, explains it: the repository is set to Manual, which requires a comment to start a review. Priya posts "@claude review" as a top-level comment, and one review runs. Her next push starts nothing, because pushes trigger reviews automatically only after someone comments "@claude review always".

One more cause was worth knowing about. A GitHub Enterprise Cloud organization that restricts access by IP address may leave the Claude GitHub App unable to access its repositories. Enabling IP allow list inheritance for installed GitHub Apps in the GitHub enterprise settings fixes this without manual configuration, because the app registers its IP ranges.